**Questions and answers: what the Claude Agent SDK inherits from Claude Code**

*How are the two related?*
The Claude Agent SDK is a collection of tools for building agents on top of Claude Code. In Anthropic's description, it gives developers the primitives to build agents for whatever workflow they are trying to automate.

*Why was Claude Code built?*
Claude Code is an agentic coding solution that Anthropic originally built to support developer productivity inside the company.

*What idea guided its design?*
Claude needs the tools that programmers use every day. That means finding appropriate files in a codebase, writing and editing them, linting, running and debugging code, and sometimes iterating until the code succeeds. Anthropic found that access to the user's computer via the terminal supplied what Claude needed to write code like programmers do.

*Did it stay a coding tool?*
No. In "Building agents with the Claude Agent SDK," dated September 29, 2025, Anthropic said it had been using Claude Code for non-coding applications including deep research, video creation and note-taking. By then it had begun to power almost all of Anthropic's major agent loops.

*Does writing code matter for agents outside software development?*
Anthropic presents code generation as a way for agents built on the SDK to take action, and says the SDK excels at it. Its reasoning is that code is "precise, composable, and infinitely reusable," making it an ideal output for agents that need to perform complex operations reliably. Developers are advised to consider which of their agent's tasks would benefit from being expressed as code.